**Q: I'm a Slack Org Admin on Enterprise Grid, sitting in the org admin dashboard, and I can't find a way to install the Claude app for the whole organization. Where is it?**

The starting point is the problem. Slack offers **Install to entire organization** only when you start from inside a workspace, so sign in to one of the Grid's workspaces rather than the Slack organization admin dashboard. Then open the Claude for Slack listing at claude.com/claude-for-slack and select **Add to Slack > Install to entire organization**. A Slack Org Owner or Org Admin can do this. Don't uninstall existing workspace installations beforehand, since that deletes those workspaces' Claude data. To finish the Claude Tag installation, return to the admin dashboard and add the app to each workspace.